**Starting a brand-new skill. Do I create the folder by hand or is there a tool?**

Use the tool. Step 3 of the skill-creator guide, kept in the plugin-dev plugin of anthropics/claude-plugins-official, says to always run the `init_skill.py` script when creating a new skill from scratch:

```bash
scripts/init_skill.py <skill-name> --path <output-directory>
```

The script generates a template skill directory that includes everything a skill requires, which the guide says makes the process much more efficient and reliable. Skip this step only if the skill already exists and what it needs is iteration or packaging. In that case, continue to the next step, editing the skill.